## `OTEL_RESOURCE_INCLUDE_HOST`

`OTEL_RESOURCE_INCLUDE_HOST`, set to `1` in `env` in the organization's JSON settings in the Enterprise Admin Console, makes Claude Code add the computer's name and ID to each OpenTelemetry record as `host.name` and `host.id`. It requires Claude Code 2.1.336 or later. The organization's value replaces the value in the developer's settings and in the computer's managed settings. If the console has no **OTLP endpoint**, the computer's name goes to the collector that the developer's or the computer's settings name.